**Is `stop_reason: "refusal"` all the information I get?**

*A request to the Claude Messages API came back with `stop_reason` set to `"refusal"`. That tells me what happened but not why. Am I stuck guessing?*

No guessing is needed. A refusal response carries an extra object named `stop_details`, and that object identifies the policy category that triggered the refusal. It is included on every model, so the same handling works whether the request went to `claude-opus-5-6`, `claude-sonnet-4-6` or another supported model. In your code, check `stop_reason` first. When the value is `"refusal"`, read `stop_details` from the same response to learn the category.